Given retries, two thinking effort levels ended at the same success rate in Anthropic's UI automation tests of Claude 4.6 models, even though one consumed roughly half the output tokens of the other, which was high. The cheaper level came close to the highest task success rate, and performance somewhat plateaued at levels above it. Anthropic's computer use best practices article of May 13, 2026 called that level, medium effort, the sweet spot for the 4.6 models.